**Q: All I want is one extra rule about docstrings. Do I really have to rewrite Claude Code's whole system prompt in the Agent SDK?**

You don't. The Claude Agent SDK lets you add an `append` property to the `claude_code` preset, which is the system prompt that the Claude Code CLI uses. Your text is added after the preset, and all built-in functionality is preserved.

TypeScript:

```typescript
systemPrompt: {
  type: "preset",
  preset: "claude_code",
  append: "Always include detailed docstrings and type hints in Python code."
}
```

Python:

```python
options = ClaudeAgentOptions(
    system_prompt={
        "type": "preset",
        "preset": "claude_code",
        "append": "Always include detailed docstrings and type hints in Python code.",
    }
)
```

A fully custom prompt string behaves differently, because the SDK then sends only what you write.